Claude Models on Google Cloud (Anthropic managed) has three settings in the `ant` CLI: the project, the workspace ID and the location. They are supplied through `--google-cloud-*` flags or `ANTHROPIC_GOOGLE_CLOUD_*` variables. In the CLI's credential order they rank after the Workload Identity Federation environment variables and before the active profile. Setting any one of the three is enough for `ant` to use them, and the credential then comes from Google Application Default Credentials.